A team that wants to run Claude Managed Agents in its self-hosted form starts by contacting its Anthropic account team, which is where requests for access go. Before asking, check whether one of your Claude Console organizations has been granted access already. If it has, signing in to the Claude Console and changing to that organization is the step to take.